A backend engineer at a logistics company has been asked to let Claude read from the shipment database, the ticketing system and an internal wiki. He expects to write three bespoke integrations, each designed from scratch.

The Model Context Protocol (MCP), an open standard for linking AI assistants to external systems, changes that plan. As Anthropic's "Skills explained" guide (March 5, 2026) puts it, "Instead of building custom integrations for each data source, you build against a single protocol." The protocol has two roles. An MCP server exposes data and capabilities, and an MCP client, such as Claude, connects to servers. For this engineer, the database, ticketing system and wiki would sit behind MCP servers that all follow the same protocol, with Claude connecting to them as the client.